Will an existing Anthropic organization be reused when a company starts calling Claude through its Google Cloud project? With Claude Models on Google Cloud (Anthropic managed), it won't. The account setup steps create another organization for the project, and it stands apart from whatever the company had before. A business that already runs Claude Enterprise, for example, has its Claude Enterprise organization plus the new project organization once setup is done.